# Code review: a launcher script that loses claude.ai plugins

A teammate submitted this wrapper for starting Claude Code in a terminal and reported that the plugins enabled on their claude.ai account, which load as `<name>@synced`, never show up.

```bash
#!/bin/sh
export CLAUDE_CODE_OAUTH_TOKEN="$TEAM_TOKEN"
export ANTHROPIC_BASE_URL="https://gateway.example.com"
claude --setting-sources project,local --safe-mode
```

**Line 2, the token.** Terminal sync, available from v2.1.273, depends on signing in with a claude.ai account. When `CLAUDE_CODE_OAUTH_TOKEN` supplies the credential in place of the `/login` sign-in, synced plugins don't sync or load. Swapping it for `ANTHROPIC_AUTH_TOKEN` or an `apiKeyHelper` script would have the same effect.

**Line 3, the base URL.** The teammate's shell profile also sets `DISABLE_TELEMETRY`. That variable alone, like `DO_NOT_TRACK` alone, still allows plugins to sync on v2.1.341 or later. Combined with an `ANTHROPIC_BASE_URL` that points at a host other than Anthropic's, it doesn't. Check the profile for `CLAUDE_CODE_DISABLE_NONESSENTIAL_TRAFFIC` too: a session with it set doesn't fetch feature flags from Anthropic, and such sessions get no synced plugins.

**Line 4, the flags.** Each of the two is enough to keep synced plugins away. A `--setting-sources` list without `user` excludes them, and so does `--safe-mode`. A session in bare mode excludes them as well.

**Suggested revision.** Remove both exports, sign in with `/login`, and launch this way:

```bash
#!/bin/sh
claude --setting-sources user,project,local
```

In the CLI, `user`, `project`, and `local` are all on by default, so a plain `claude` loads the same setting sources.